**Per-level `supported` flags under `effort`**

`items.capabilities.effort.xhigh.supported` and `items.capabilities.effort.max.supported` are read-only Booleans in the `anthropic_models` data source of the Anthropic Terraform provider. The first says whether a model supports the `xhigh` effort level, and the second does the same for `max`. The remaining levels of effort (`reasoning_effort`), namely `low`, `medium` and `high`, each have a `supported` Boolean of their own in the same position.

```
items.capabilities.effort.low.supported
items.capabilities.effort.medium.supported
items.capabilities.effort.high.supported
items.capabilities.effort.xhigh.supported
items.capabilities.effort.max.supported
```